**If I hand a conversation to a Claude model that can't read the old model's thinking, does the request fail? Am I charged for those blocks?**

Neither happens. Under preserved thinking, which governs whether Claude can use thinking blocks sent back from earlier turns, a block that the new model can't use never causes an error. The Claude API drops it for that request and leaves it off the bill, and the model answers without that reasoning.

Take a conversation that starts on Claude Fable 5.1 and moves to Claude Opus 5.5. Opus 5.5 can't read Fable 5.1's blocks, so they are dropped for its request, unbilled, and Opus 5.5 replies without them.